A dog groomer wants to look over her new social posts in the chat, possibly hours later after her last appointment, without finding dead previews.

Canva's autofill thumbnails from `design.canva.ai` expire within minutes, so the canva-creator skill in Anthropic's small-business plugin gives Claude other ways to show designs. There are two main options. Claude can let the native Cowork carousel render the tool result automatically, or it can export each design via `POST /exports` and embed the permanent export URL that comes back.

As a final fallback, Claude links to the design's permanent edit URL, which has this shape:

```
https://www.canva.com/d/{design_id}
```

The skill tells Claude never to embed the expiring `design.canva.ai` links, since they show up as broken "Show Image" placeholders.